**Exercise: predict the result of each push**

A self-hosted Claude Managed Agents server decides where agents may clone and push from two lists in its YAML settings file. `allowed_hostnames` names the Git hosts, GitHub or any other, and `allowed_push_refs` names the branches that accept pushes. Assume these settings have been applied:

```yaml
git:
  allowed_hostnames:
    - github.com
  allowed_push_refs:
    - refs/heads/agent/
```

**1. The agent pushes to `agent/update-readme`. Allowed?**
Yes. An entry ending in `/` covers all branches under it.

**2. The prompt named no branch, and the agent pushes to `main`. What happens?**
`main` lies outside `refs/heads/agent/`, so the server refuses. Only at that point does the server tell the agent which branches are allowed. Naming the branch in the prompt would have avoided the failed attempt.

**3. An engineer keeps valuable commits on `agent/long-running`. The agent force pushes there. Does the server stop it?**
No. Agents can force push to every branch that you allow, and doing so can erase the history. Blocking a force push is something only the Git host can do, so that branch needs protection on the host.

**4. An operator removes `allowed_push_refs` and applies the change. What can agents do now?**

```yaml
git:
  allowed_hostnames:
    - github.com
```

They have read-only access. Cloning from `github.com` still works, and pushing does not.

**5. An operator edits the file to add a second host and stops there. Is the job done?**
Not yet. Applying the change is the final step of allowing a host.